**Cache reads dropped to zero after our fallback kicked in. The prompt was identical, so why?**

An identical prompt isn't enough, because the prompt cache on the Claude API is per-model. If one turn ran on `claude-opus-5-6` and your fallback sent the next to `claude-sonnet-5-6`, the second request can't reuse what the first one cached.

Cache diagnostics, which compares a request with the one you name in `diagnostics.previous_message_id`, reports this as a `cache_miss_reason` with `type` set to `model_changed`: the `model` value differs from the previous request. Fallbacks, routers and A/B tests are typical causes. To avoid it, hold the model constant within a cached conversation, for example by assigning an A/B variant once per conversation instead of once per request.